**Design note: one retry service for four Claude deployments**

This service retries refused Messages API requests on a second model and redeems fallback credit, a beta feature in which the refusal returns a token that makes the retry cheaper. It will run on the Claude API, both Google Cloud offerings and Microsoft Foundry (hosted on Azure).

*Header.* We send `fallback-credit-2026-07-01` on every deployment, on first requests and retries alike. That value works wherever fallback credit is supported, as does the older `fallback-credit-2026-06-01`.

*Rejected alternative.* We considered `server-side-fallback-2026-07-01`. The Claude API and Microsoft Foundry would accept it, since they belong, with Claude Platform on AWS and Claude Models on Google Cloud (Anthropic managed), to the group where any of four headers is enough: `fallback-credit-2026-07-01`, `fallback-credit-2026-06-01`, `server-side-fallback-2026-07-01` or `server-side-fallback-2026-06-01`. Google Cloud ruled it out. The Anthropic managed offering allows both header families, but Claude Models on Google Cloud (Google managed) names only the two `fallback-credit-*` values.

*Models.* A shared header doesn't give us a shared model list. On Microsoft Foundry (hosted on Azure), fallback credit is in beta for Claude Sonnet 5.5, Claude Sonnet 5.6, Claude Opus 5 and Claude Opus 5.5 only. Claude Opus 5.6 and all Claude Fable and Claude Mythos models are missing from that list, although Microsoft Foundry (hosted on Anthropic) includes Claude Opus 5.6 along with three Fable and two Mythos models. Our Azure-hosted configuration draws its models from the four supported ones, and model choices are stored per deployment.